A fresh Claude Code install already approves a small number of safe commands. Allowing more of them through the `/permissions` command extends this starting set, because your entries are added on top of it. Behind those approvals sit several layers: human oversight, static analysis, detection of prompt injection and sandboxing (which starts turned off, and which organization policy can disable). Together, these layers form the Claude Code permission system.